Each year a release manager at a travel booking company faces the same two worries. She fears that customers will find the weak points first, during the busiest days, and she dislikes seeing work stall while releases are on hold.

Both worries match topics that the claude.com listing gives for the Shopify webinar "Engineers, agents, and Black Friday: what Shopify learned at peak," dated December 3, 2026. The first is "How to break your systems on purpose, months before your customers can." The second is "How to keep engineers and agents merging through a deploy freeze without putting the peak at risk." A deploy freeze is the hold on releases that she has in mind, and the topic covers agents as well as engineers. Farhan Thawar, Shopify's VP and Head of Engineering, is the speaker.